`claude_artifact_listing_lock_updated` is an activity type in the Compliance API feed (`GET /v1/compliance/activities`). It records that an organization admin either locked a Claude artifact as unlisted, which stops the owner from listing it again, or removed such a lock. The `action` field takes one of three values: `locked`, `unlocked` or `unspecified`. `claude_artifact_id` identifies the artifact. The lock has no effect on who is able to open the artifact.